`request-id` is the header in which the Claude API supplies the identifier of a request. On August 19, 2025, that header gained a companion: error response bodies began to include the request ID directly. The change was an addition, so the existing `request-id` header stayed in place alongside the copy of the ID in the error body.